# Worked example: which leading tokens /math-proof:siege reads as settings

Mathematics problems often open with an equation, so the /math-proof:siege skill in Claude Code's math-proof plugin has a rule for telling its own settings apart from the problem text. A token at the start of the invoking message counts as a setting when its left side is a word of two or more capital letters and underscores and its right side is a whole number (for DIR, a path). Settings go before the problem. Here is how the rule sorts several opening tokens.

- `MAX_ROUNDS=8`: a setting. The name is all capitals and underscores, and 8 is a whole number.
- `n=3`: mathematics. The left side is a single lowercase letter.
- `N=pq`: mathematics. The left side is a single letter, and `pq` is not a whole number.
- `AB=AC`: mathematics. The name has two capitals, but the right side is not a whole number.
- `f(x)=…`: mathematics, since the left side is not all capitals.
- Any "=" deeper inside the problem statement: mathematics.

The awkward case is a leading token like `AB=5`. It has the form of a setting, but AB is not among the eight accepted names: DIR, ESC_ROUND, WAVE, WAVE_DEEP, MAX_ROUNDS, MIN_ROUNDS, REFINE_STEPS and MAX_COMMIT. The skill treats this as an error. It instructs Claude to say that the name is not a setting of /math-proof:siege, list the accepted names, point out that a problem containing such a token can be supplied as a file path instead, and stop before anything is created.